**Is the eval case well posed? Criteria, specification and wording**

A case in an eval for a Claude-based application is only useful if its score says something about the model. Three properties of how a case is written affect that.

The first is the success criterion. A practical test is to imagine two independent domain experts looking at the same output. If they would agree on pass versus fail, the criterion is unambiguous. An instruction such as "write a *good* summary" fails this test, because reasonable people differ on what is good. Scores on such a case reflect the grader's opinion as much as the model's capability.

The second is how much the prompt specifies, and it can go wrong in opposite ways. An under-specified case leaves a required output, filename or format unstated. An over-specified case spells out a step-by-step recipe, and the model has nothing left to decide. Repairing one failure should not produce the other: the prompt names what must be delivered without dictating each move.

The third is the origin of the difficulty. Some cases look hard only because they are worded obscurely, and their scores measure prompt-deciphering. The remedy is to state the problem plainly and let the problem itself be hard.

These checks belong to a close read of twenty to fifty sampled cases. For sets beyond a few hundred items, a per-case LLM auditor (one isolated model call per case) covers the first property through its `ambiguous` flag, one of seven alongside `gold_suspect`, `answerable_from_memory`, `grader_too_strict`, `grader_too_lenient`, `trivially_cheatable` and `other`.